`voyage-4-large`, `voyage-4`, and `voyage-4-lite` are Voyage AI's recommended models for general-purpose text embeddings, which are numerical representations of text used to measure semantic similarity. Each has a different strength: `voyage-4-large` gives the best quality, `voyage-4-lite` has the lowest latency and cost, and `voyage-4` offers balanced performance. These models come from Voyage AI by MongoDB, a third-party provider, because Anthropic offers no embedding model of its own.